Underscores in a reason value, as in `credential_exposure`, are what a client receives once it leaves out the `ce-plugins-2026-09-01` beta header. The hyphenated spelling of that same value is `credential-exposure`. A client that omits the beta header must also supply a valid `anthropic-version` header. Both rules concern the Plugins API for Claude Enterprise organizations and its `content_scan.reason` response field. They came with the API's exit from beta on December 14, 2026, when the beta header ceased to be required.